A drop from 48 hours to 2.5 hours makes bug fixing 19 times faster, and the fixes that users request most arrive on their phones within one to five days. Both claims come from etoro, the trading and investing company, as reported in Anthropic's customer case study. They describe etoro's fix process with AI at its center, including AutoFix, which resolves bugs in the new mobile app unattended.